# Questions from administrators about Claude Code 2.1.260

*We push a company CLAUDE.md through server-managed settings. Will users see the security approval dialog for it?*

Not on Claude Code 2.1.260 (September 3, 2026). That release changed server-managed settings so that a managed CLAUDE.md, set through `claudeMd`, no longer triggered the dialog.

*Does that mean server-managed settings never need approval?*

No. Hooks, shell-command settings, sandbox settings and unsafe `env` settings still required approval after the change. Only `claudeMd` was exempted.

*After upgrading, one of our permission rules is reported as invalid, although nobody edited it. Why?*

Look for text after the closing parenthesis, as in this rule:

```text
Bash(ls) x
```

Such rules never matched anything. Earlier versions ignored them silently, and 2.1.260 started reporting them as invalid settings. The report exposes a rule that had never been working.

*A Windows path rule produces a settings error. What is wrong with it?*

Consider this example:

```text
Edit(C:\dir\(name)\**)
```

Claude Code reads `\(` as an escaped parenthesis instead of a path separator. In 2.1.260 the settings error for such rules was improved to suggest an unambiguous spelling.

*Our identity provider omits the id_token when the Claude apps gateway refreshes a sign-in. Is there a setting for that?*

There is one for a specific case. Version 2.1.260 added `oidc.scope_on_refresh` to the Claude apps gateway for identity providers that return an id_token on refresh only when they are asked for `openid` again. The same release improved the gateway's refresh-failure log so that it names the step that failed.